**Q: I'm logged in to claude.ai in Claude Code, and work just gave me a bearer token for their LLM gateway. Do I need to log out or approve something first?**

Neither. Set the gateway variables, `ANTHROPIC_BASE_URL` and `ANTHROPIC_AUTH_TOKEN`, for the Claude Code CLI or the VS Code extension. `ANTHROPIC_AUTH_TOKEN` takes the place of your claude.ai login right away, and no further step is needed to finish the switch. The approval step you may have heard of belongs to `ANTHROPIC_API_KEY`, which has to be approved in `claude` before interactive sessions and the extension stop using your login. Run `/status` if you want to confirm which credential source is active.